**The Claude Code installer seems to have finished on my Windows machine. How can I tell that it really installed, and is the check different for PowerShell and CMD?**

One check covers every installer. Open a new terminal, not the window where the install ran, and enter:

```powershell
claude --version
```

A working Claude Code install replies with a version number, for example:

```text
2.1.211 (Claude Code)
```

That number is only a sample of the format, so yours may differ. It makes no difference whether you installed with `irm https://claude.ai/install.ps1 | iex` in PowerShell or with the `install.cmd` command in CMD, because the confirmation step is identical.